**Building a thread viewer in Java. What should I group on, and what's the unique key per row?**

Group on `workflowRunId` and key each row on `sessionThreadId`. In Claude Managed Agents (beta), a thread created by a workflow run carries that run's `workflow_run_id`, and so does the `session.thread_created` event announcing it. The field is `workflowRunId` in Java, `workflowRunID` in PHP, and `WorkflowRunID` in C# and Go. A thread outside any run has it set to `null`, which the Java SDK presents as `Optional.empty()`.

For the row key, `session_thread_id` (`sessionThreadId` in Java) is what tells one run's threads apart. The `agent_name` field (`agentName` in Java) won't do, because several threads of a single run can share the same name.